**A dashboard that undercounts retried requests**

A usage dashboard built for Claude API traffic shows fewer tokens than expected on requests where one model refused and another answered. The likely reason is that it logs only the top-level counts, which belong to the answering attempt alone and are never summed across models. With server-side fallback (beta, header `server-side-fallback-2026-07-01`), the fix is to loop over the array that records every attempt and keep each model's numbers separately. That array is `usage.iterations`.